`view_range` is an optional input of the `read` tool in the `agent_toolset_20260401` toolset of Anthropic's beta Managed Agents API. It is an array of exactly two numbers, `[start_line, end_line]`, counted from 1 and inclusive at both ends. Omitting it returns the entire file. An `end_line` of 0 or a negative number means "to end of file". The input below asks for lines 10 through 20.

```json
{
  "file_path": "main.go",
  "view_range": [10, 20]
}
```